**Q: I've always swapped the `tools` array whenever my agent needed a different tool mid-conversation. A colleague says that hurts prompt caching. Is that true, and is there a better way in the Anthropic TypeScript SDK?**

Your colleague is right. Changing `tools` in the middle of a conversation misses the prompt cache for everything sent so far.

The alternative is the `inline-tools-2026-09-15` beta, under which a tool change is sent as a message instead. The SDK's `BetaToolRunner`, the beta tool runner created with `anthropic.beta.messages.toolRunner()`, has two methods that do this for you: `addTools()` and `removeTools()`. When you use them, the `tools` parameter goes out on every request exactly as you first passed it. You have to enable the beta yourself with `betas: ['inline-tools-2026-09-15']`.